**I remember the target for a plugin skill's SKILL.md body being about 1,500 to 2,000 words, with the rest split out. Have I got that right?**

You have. The skill-development skill in the plugin-dev plugin for Claude Code says to keep SKILL.md lean and to target 1,500-2,000 words for the body. Detailed content moves to the `references/` directory, which holds documentation that Claude loads into context as needed.

It suggests a file for each kind of material. Detailed patterns go to `references/patterns.md`, and advanced techniques go to `references/advanced.md`. Migration guides belong in `references/migration.md`, while API references belong in `references/api-reference.md`.